Claude Cowork works by delegation. A user describes a task, supplies context and tools, defines what good looks like, and comes back to finished work. A Claude chat follows a different pattern, collaboration: the user and Claude prompt and respond back and forth, working toward an answer together. The difference between collaborating and delegating makes Claude Cowork a fundamentally different way of working with Claude.